Safari users need more care than others when an app shares a screen through the Zoom Video SDK. The partner-built Zoom plugin's Video SDK web reference flags Safari with a warning at version 15+, and its notes on Safari state a requirement of macOS 15+ for the feature. By contrast, the same reference shows screen share as supported without a warning in Edge 80+, Chrome 80+ and Firefox 75+.